A hotel group's HR director has a polished sick-leave draft on Friday afternoon and is tempted to post it on the intranet before the weekend. The draft came from the `policy-drafting` skill in the employment-legal plugin of Anthropic's claude-for-legal repository, which labels its output "Draft, not a policy in effect." The label explains the risk. According to the skill, publishing a handbook policy has legal consequences: in several states it can bind the company as a contractual promise, and wage, leave and accommodation policies are routinely read against the employer. Before rollout, a licensed attorney, solicitor, barrister or other authorised legal professional in the jurisdiction reviews it, edits as needed and takes professional responsibility. The notice ends, "Do not publish or distribute this draft unreviewed." The director's next move is to send it to counsel.